**Defaults for an HTTP client that administers tunnels**

A client that talks only to tunnel endpoints can attach the same three headers to each call, because none of the endpoints is exempt from them. A CA (certificate authority) upload, for example, starts like this:

```http
POST /v1/tunnels/{tunnel_id}/certificates
Authorization: Bearer <token>
anthropic-version: 2026-10-21
anthropic-beta: mcp-tunnels-2026-06-22
```

The bearer value is the Workload Identity Federation (WIF) exchanged token. This trio is the required header list of the Tunnels API for MCP tunnels on Claude Platform (research preview), not for Claude Enterprise.